**Continuity through change in Claude Tag**

Continuity through change is one shape of standing responsibility in Claude Tag, a standing responsibility being a job that Claude carries on its own in a channel. It applies to work that runs for months while people rotate. Claude remembers what was decided and why, answers the question "where did we land on this," and points out when a new proposal contradicts an earlier call.